**Guarding a tool-execution loop against malformed output**

Before an agent on a Claude API message thread (beta) runs the tools that a response asks for, it should confirm that the output matched the schema. In the rare case that it didn't, the tool calls must not run and the thread must not continue, even if the response was stored. Models later than Claude 5.5 can signal the problem in two ways: an `error` event, when a stream already delivered part of a strict tool call, or the stop reason `schema_enforcement_failed`.